AWS CloudTrail logs a call in your account whenever Anthropic assumes one of the IAM roles for your Amazon S3 customer-owned storage bucket (Enterprise Frontier Safeguards, beta). Open **Event history** and select `us-east-2`, since it displays a single AWS region at a time. Records are kept there for 90 days, and no setup is needed. On each one, a source identity names the kind of work, and all later calls in that session carry it as well.